**Hook events and hook types in the Python Claude Agent SDK, versions 0.1.26 to 0.1.29**

A hook is a callback that the Python Claude Agent SDK runs when a named event occurs in a session. Each event described here came with two types: an input type for the data the callback receives, and a hook-specific output type for what it returns.

Version 0.1.26 introduced `PostToolUseFailure`, the event for handling tool use failures. Its types were `PostToolUseFailureHookInput` and `PostToolUseFailureHookSpecificOutput`.

Three more events followed in version 0.1.29. `Notification` handled notification events, with `NotificationHookInput` and `NotificationHookSpecificOutput`. `SubagentStart` handled the startup of a subagent, with `SubagentStartHookInput` and `SubagentStartHookSpecificOutput`. `PermissionRequest` handled permission requests, with `PermissionRequestHookInput` and `PermissionRequestHookSpecificOutput`.

Version 0.1.29 also filled in fields that existing hook types had been missing:

| Hook type | Fields added in 0.1.29 |
|---|---|
| `PreToolUseHookInput` | `tool_use_id` |
| `PostToolUseHookInput` | `tool_use_id` |
| `SubagentStopHookInput` | `agent_id`, `agent_transcript_path`, `agent_type` |
| `PreToolUseHookSpecificOutput` | `additionalContext` |
| `PostToolUseHookSpecificOutput` | `updatedMCPToolOutput` |

The first three rows are inputs, so a callback reads those fields. The last two rows are outputs, so a callback sets them in its return value. A project that only needs to react to failed tool calls can work from version 0.1.26, whereas one that reacts to subagent startup, notifications or permission requests needs 0.1.29 or later.